# How to turn Anthropic email updates off or on for a Claude Enterprise organization

These steps change **Email updates from Anthropic**, the Enterprise plan setting that controls whether members get Anthropic's emails about new features, tips, and occasional offers. You need to be an Owner, a Primary Owner, or a member with a custom role that includes Owner access.

1. Go to **Anthropic support and updates**. Some organizations see this section under the name **Anthropic updates**.
2. Find **Email updates from Anthropic**.
3. To stop the emails, turn the switch off and then select "Turn off" in the dialog.
4. To resume the emails, turn the switch on. This direction has nothing to confirm.

**Checking your work.** Don't look for a Save button, because there isn't one. The setting saves automatically and shows no confirmation message, so the position of the switch tells you the current setting. A failed save does produce a message: "Email updates from Anthropic could not be saved. You can try again."

**Allowing for delay.** A change can take some time to take effect in either direction. After you turn the setting off, members may still receive an email during that time. After you turn it on, the switch shows as on right away, but the change itself can take longer.

**Finding the record.** Every change to the setting is recorded in two places: your organization's audit log and the Compliance API.